Failed syncs from TRES Finance to an enterprise resource planning (ERP) system are investigated by filtering on status = "failed" in the ERP Post-Sync report. The tres-report-advisor skill, part of the TRES Finance plugin for Claude Code, also names this report, API type `POST_SYNC_JOURNAL`, for keeping an ERP audit trail and for reconciling the sync by comparing it against the ERP itself.